**I'm new to self-hosted sandboxes with Claude. When a worker polls for work, what kind of thing does it get back?**

It receives a `BetaSelfHostedWork` object. That is the return type of the Claude API's beta Poll for Work endpoint, `GET /v1/environments/{environment_id}/work/poll`. The object is a work resource, and it stands for one unit of work in a self-hosted environment, which the environment worker then executes in a self-hosted sandbox.

In the example JSON response, you can recognize it by `"type": "work"`. In ordinary use the pre-built environment worker from Anthropic's SDKs and CLI is what requests these objects, because it calls the endpoint automatically.